**Blitzy**

Blitzy appears under Coding tools in Powered by Claude, the claude.com directory of businesses that use Claude. It describes itself as the first autonomous software development platform built for large, complex enterprise codebases. By its own account, the platform ingests millions of lines of code, maps every dependency, and then orchestrates thousands of specialized agents to plan, build and validate production-ready code. The listing says Claude powers the core of this process, from relationally mapping entire codebases to writing, refining and testing code before handing it back to engineers.